`url` is a required string in every entry of `mcp_servers`, the array that the beta MCP connector reads in a Claude Messages API request. It holds the address of the Model Context Protocol (MCP) server and must start with `https://`. The server behind that address may use either of two transports, Streamable HTTP or SSE, since the connector supports both.

```json
{
  "type": "url",
  "url": "https://example-server.modelcontextprotocol.io/sse",
  "name": "example-mcp"
}
```